An audit of older Messages API code ahead of a switch to Claude Sonnet 5.6 should look for patterns that now fail. Search Claude Sonnet 4.6 code for a thinking budget, for `temperature`, `top_p` or `top_k`, and for a tool choice of `any` or `tool`, which forces tool use. Code targeting Claude Haiku 4.5, Claude Sonnet 4 or Claude Sonnet 4.5 needs those same searches plus a fourth, for a `messages` list that closes with an assistant turn already started. That last pattern is called prefill.